Before asking a developer to build anything, a workspace administrator at an architecture firm wants a quick terminal check of which labels exist under one category for the firm's Claude projects. He has curl and no SDK installed.

One call to List Project Tag Values in the Claude Admin API does it:

```bash
curl https://api.anthropic.com/v1/organizations/apps/project_tag_keys/$PROJECT_TAG_KEY_ID/values \
    -H 'anthropic-version: 2026-10-21' \
    -H 'anthropic-beta: ce-project-tags-2026-10-09' \
    -H "Authorization: Bearer $ANTHROPIC_API_KEY"
```

`PROJECT_TAG_KEY_ID` holds the tag key's ID, prefixed `tkey_`. `ANTHROPIC_API_KEY` holds an organization-level Admin API key with the `read:project_tags` scope. The `anthropic-beta` header is required, and dropping it returns `404`. With no query parameters, he gets up to 20 values, archived ones excluded, ordered by their lower-case form. The Admin API for project tags is in beta for eligible Claude Enterprise organizations.